Mei is trying out an unfamiliar open-source project on her Linux laptop and letting Claude Code run its build scripts. She'd like the operating system itself to restrict which files and network hosts those commands can touch.

The Claude Code sandbox provides that. She turns it on by running `/sandbox` in a session. It puts an OS-level limit on the filesystem and network access of Claude's shell commands, and it works on macOS, Linux and WSL2. It also picks up her existing `Read` deny rules and `WebFetch(domain:...)` rules, the permission rules that cover files and domains.

Mei should keep two limits in mind. The sandbox isn't a security boundary, so to limit what Claude Code itself can reach, she runs Claude Code in a container or virtual machine. Also, by default Claude can still ask to retry a blocked command outside the sandbox.